**Q: A colleague told me that if I only connect one platform to the Brand Voice plugin, it should be Notion. Is that right, and why?**

Your colleague is right. The README for Tribe AI's Brand Voice plugin for Claude Cowork says to connect at least one platform and recommends Notion, because Notion federates across other services. It calls the Notion MCP connector (`https://mcp.notion.com/mcp`) the discovery backbone: through it, brand discovery reaches connected Google Drive, SharePoint, OneDrive, Slack and Jira. The Notion connector has a second job in the plugin as well, which is storing the output guidelines that Brand Voice produces.